"Commit the eval (Recommended)" and "Commit the eval and transcripts", two choices at the close of the claude-api skill's `/claude-api build-eval` workflow, differ by a single directory. The first contains four things: the runner, the inputs, the grader and `.claude/hillclimb/<flow>/` minus `traces/`. The second contains those same four things with `traces/` added back. That directory holds the eval's transcripts, and including it pays off only if they are evidence the user wants in the repo.